Thinking budgets and the sampling parameters `temperature`, `top_p` and `top_k` return errors on Claude Sonnet 5.6, so Messages API code written for Claude Sonnet 4.6, Claude Sonnet 4.5, Claude Sonnet 4 or Claude Haiku 4.5 must drop them. Prefill, which means ending `messages` with a prefilled assistant turn, returns errors too. That last item is a change for code coming from Claude Sonnet 4.5, Claude Sonnet 4 or Claude Haiku 4.5.